**Q: Quick check: in Zoom Contact Center, changing an outbound campaign's status uses the same scope as editing the campaign itself?**

Yes. The Zoom plugin's granular scopes reference, in Anthropic's knowledge-work-plugins repository, assigns `contact_center:update:outbound_campaign:admin` both to updating an outbound campaign and to updating its status. The remaining campaign endpoints use the same `outbound_campaign` resource: `contact_center:write:outbound_campaign:admin` creates a campaign, `contact_center:read:outbound_campaign:admin` gets one campaign or lists them, and `contact_center:delete:outbound_campaign:admin` deletes one. Listing campaigns is covered by the ordinary read scope, so no separate list scope appears for them.